**Q: I'm new to UX research and haven't run my interviews yet. Am I right that the research-synthesis skill in Anthropic's Design plugin isn't where I'd look for an interview guide?**

You're right. The research-synthesis skill, invoked as `/research-synthesis`, works on data that you have already collected and turns it into actionable insights. For the earlier work, its file in the anthropics/knowledge-work-plugins repository sends you to a separate skill: "See the **user-research** skill for research methods, interview guides, and analysis frameworks." Look to user-research for your interview guide, and for methods and analysis frameworks as well. Once you have transcripts or notes from the interviews, `/research-synthesis` accepts them as input.